**Big picture for bringing our own encryption key**

*Pretty new to this! I've been asked to automate customer-managed encryption keys for our Anthropic workspaces. Which parts of the API are involved, start to finish?*

Two Admin API resources take part. The first is the external key, which is the API's record of your customer-managed encryption key (CMEK). It lives at `/v1/organizations/external_keys`, and the Python SDK handles it with `create` and `validate` on `client.beta.organization.external_keys`.

The second is the workspace. Attaching the key is an ordinary workspace update that passes the key's ID in the `external_key_id` parameter:

```python
client.beta.organization.workspaces.update(
    "<workspace-id>", external_key_id="ekey_..."
)
```

So key operations go through `external_keys`, and the link between key and workspace goes through `workspaces`. These accessors are in SDK releases from August 26, 2026 on.